**The Billing role as an approver**

The Billing role in a Claude organization is one of two roles that can approve a Linked billing link, and Admin is the other. Linked billing is a Claude Platform OAuth feature in beta that lets an app bill Claude API requests to a customer's organization. The role that counts is the one held in the customer's Claude organization. An operator's product should name these two roles to real customers ahead of linking.